Personal settings, repository rules and pull request comments can conflict after Claude's PR Steward agent starts on a GitHub pull request. Between your settings and the repository's rules, the rules apply. Between your settings and your own comments on that pull request, the comments apply. Asking PR Steward in a comment to stop or hold off overrides the repository's rules as well. Those rules live in `.claude/skills/steward/SKILL.md`.